**Invoice links rejected, embedded invoices accepted**

A billing tool passes Claude links to invoice images through the Messages API, and every such call now fails. Sending the bytes inline fixes it, as in this Python image block:

```python
{
    "type": "image",
    "source": {
        "type": "base64",
        "media_type": "image/png",
        "data": image1_data,
    },
}
```

Uploading with the Files API and citing the `file_id` is equally valid. When linked images or PDFs fail because the organization has disabled **Allow images and PDFs by URL**, the code reported is `organization_media_urls_disabled`.